**Tracking contract renewal and cancel-by deadlines**

Renewal and cancel-by deadlines in a contract repository (Ironclad) are the subject of one of Anthropic's legal agent templates. A team gives it a window of days and asks for playbook deviations through a steering event, a message sent to the agent's session:

```
Scan renewals <X>–<Y> days out, flag playbook deviations
```

Work is split among three worker subagents: repo-reader, deadline-calculator and alert-writer. Matched to the commercial-legal plugin, this Claude Managed Agent template appears in anthropics/claude-for-legal as `renewal-watcher`.